**Defining a Claude skill in Terraform**

A Claude skill is a directory of files with a `SKILL.md` at its root. The Anthropic Terraform provider, which is in public beta and is installed from the source address `anthropics/anthropic`, manages such a skill through the `anthropic_skill` resource.

The resource describes a skill file by file. Each file gets its own `file` block (the schema type is Block Set), and all of the files sit in one top-level directory that has `SKILL.md` at its root. The list of blocks has to be complete, because a new version of the skill contains only the files that the configuration declares.

```terraform
resource "anthropic_skill" "example_skill" {
  display_name = "House SQL style"

  file {
    path    = "sql-style/SKILL.md"
    content = <<-EOT
      ---
      name: sql-style
      description: Write SQL that follows the team's house style.
      ---

      Lowercase keywords, one clause per line, CTEs over nested subqueries.
    EOT
  }

  file {
    path    = "sql-style/conventions.md"
    content = "- lowercase keywords\n- one clause per line\n- prefer CTEs\n"
  }
}
```

In this example from the resource's documentation, `SKILL.md` is written inline as a heredoc (`<<-EOT`). Front matter between two `---` lines gives the `name` and `description`, and the skill's instructions come after it. The supporting file `conventions.md` has a second block under the same directory, `sql-style/`.

Only `path` is required in a `file` block. It is the file's path within the skill. The file's data comes from exactly one of two arguments: `content`, which holds UTF-8 text, or `source`, which names a file on disk to upload.

The `display_name` argument is optional. It is a single-line label of up to 255 characters, and it falls back to the `name` in `SKILL.md` when omitted. Changing the label later replaces the skill and deletes every published version.